An engineering manager named Olu keeps a spreadsheet of ideas and wants help spotting the work that is most worth doing. Claude Code's `/big-bets` command finds high-value work, provided that several conditions are met.

The command needs auto mode, and without it Claude Code reports `/big-bets needs auto mode`. It also needs a Max, Ultra, or Enterprise plan, or a Premium Team seat. Olu is on a Team plan with a Standard seat, so she sees `/big-bets isn't available on Standard seats`. A Premium seat would satisfy that requirement.

An eligible plan doesn't guarantee access, because the organization can still block the command. `Ask your admin to turn on /big-bets` means an administrator has to enable it, and `Your organization doesn’t allow this upload` is a second organization-level block. With an eligible seat, auto mode on and neither block in place, Olu types `/big-bets`.